**Q: QuickDesign CLI: product URL in, lots of ad ideas out. How?**

Use the Smart Ad Creator feature of @quickdesign/cli in its Advantage+ mode. Smart Ad Creator takes a product URL and can either produce a single concept ad or, with Advantage+, fan out 16 concepts in parallel. The Advantage+ command looks like this:

```bash
quickdesign ad-creator advantage-plus \
  --product-url https://kizik.com/products/bowen-black --wait -o ./ads
ls ./ads/   # one .jpg per completed concept
```

Replace the value of `--product-url` with your own product page. Here `-o` points to a folder instead of a single file, and that folder receives one .jpg for each concept that completed.